**Q: Our team really wants this deal approved, so I figured the ic-memo skill would write a persuasive memo and keep the downsides quiet. Isn't that the point of it?**

No, its instructions point the other way. The ic-memo skill in Anthropic's anthropics/financial-services repository says investment committee (IC) memos should be factual and balanced, presenting both the bull case (for the deal) and the bear case (against it) honestly. On risks it is blunt: "Don't minimize risks. IC members will find them anyway; credibility matters". The format reflects this, placing the top 3 risks and mitigants in the Executive Summary and giving Risk Factors a page of its own.